Did the failed request leave things half done? An on-call developer at an HVAC quoting service asks this after an Admin API call, meant to link a Claude workspace to the company's Amazon S3 bucket, returns an error.

The error itself answers the question. For customer-owned storage in Enterprise Frontier Safeguards (EFS, in beta), a failed attach is diagnosed through `error.details.error_code`. Two of the documented codes are `human_review_on_with_external_storage`, fixed by setting `human_review` to type `disabled` in the same request, and `storage_not_attachable`, which can mean that the bucket isn't activated or that `external_storage_id` doesn't name External Storage in your organization.

A request that fails with one of the documented attach codes changes nothing, with one exception: the `message` may list changes that were saved. The developer reads both the code and the `message` before deciding whether anything needs undoing.